The `claim-chart` skill in Anthropic's claude-for-legal litigation-legal plugin tells Claude to confirm the element list with the user before it maps any evidence in a civil element chart. When the jurisdiction is somewhere other than Delaware, New York or California, Claude asks: "Does your jurisdiction's pattern instruction add / drop / reword any of these?" If the answer is yes, Claude uses the user's version of the elements.